**I switched my memory listing on Bedrock to include the text of each memory, and now I never get more than 20 results in a page. Did I break something?**

Nothing is broken. In the Claude API's memory endpoints on Amazon Bedrock, the `view` query parameter determines whether each `memory` or `memory_version` in the response includes its `content`. List operations default to `basic`, where `content` is `null`. Once you set `view` to `full`, a list operation returns at most 20 items per page.

If you only need the text of a particular memory, you can list with the default `basic` view and then call Retrieve a Memory, `GET /anthropic/v1/memory_stores/{memory_store_id}/memories/{memory_id}`, which defaults to `full`.